Devon runs endpoint management for a regional office, and a field inspector reports that Claude Desktop offers no way to log in with the agency account. When **Sign in with your organization** is absent from the Claude Desktop sign-in screen in a Claude for Government deployment, the configuration never reached the app.

Devon works through four steps. First, he opens his device management console and confirms whether the policy was delivered to the inspector's machine. Second, he checks the diagnostic report, which is run from the Help menu in Claude Desktop and shows the configuration the app loaded. Third, he fixes whatever those two checks turn up. Finally, the inspector fully quits Claude Desktop and reopens it.